**My notes say to keep skill lists tiny because the cap is low. What's the real ceiling, and how is it counted?**

The maximum in Claude Managed Agents (beta) is 500 skills per session. Skills are the reusable, filesystem-based resources that give an agent domain-specific expertise. The limit belongs to the session rather than to an individual agent: skills are counted once across all of the session's agents. With a single agent, that simply means up to 500 skills. With several agents in one session, they share the same 500, so adding another agent does not raise the ceiling. When you check your setup against the limit, look at the session as a whole.